A small-business owner using Samir's bookkeeping app needs to reach Anthropic's verification pages, and Samir, who built the app on the Claude API, wants to give her a link she can follow.

The Claude API has an endpoint for this, Create Action URL. It creates a link that sends a user profile's end customer to the Verification Portal. A user profile is the record that a platform registers for each end customer it serves, and its ID goes in the path:

```
POST /v1/user_profiles/{user_profile_id}/action_urls
```

Samir replaces `{user_profile_id}` with the ID he received when he registered the business owner through `POST /v1/user_profiles`. The method is POST and the path ends in `action_urls`. The link is meant for the end customer whom the profile represents, so Samir passes it to the business owner, and it takes her to the Verification Portal.